**Which advisor models return encrypted output?**

*I thought only the top-tier models hid their advice in the Claude API advisor tool, but I'm seeing `encrypted_content` from Haiku 5.5. Is something misconfigured?*

Nothing is wrong: Claude Haiku 5.5 is one of the encrypting advisors. In the advisor tool (beta), an advisor that returns encrypted output produces an `advisor_tool_result` block whose `content` has type `advisor_redacted_result`, with the fields `encrypted_content` and `stop_reason`. These advisor models behave that way:

- Claude Opus 5.6, Claude Opus 5.5 and Claude Opus 5
- Claude Fable 5.2, Claude Fable 5.1 and Claude Fable 5
- Claude Mythos 5.2, Claude Mythos 5.1 and Claude Mythos 5
- Claude Sonnet 5.6 and Claude Sonnet 5.5
- Claude Haiku 5.5

Opus 4.8, by contrast, returns a plaintext `advisor_result`.